Kwame, chief of staff at a software firm, has the survey export ready and an empty chat bar in front of him. "Summarize this" seems too thin for something the executives will read.

For engagement surveys in Claude Cowork, the recommended prompt is:

```
Theme the open-text survey responses, segment by team and tenure where the data allows, and separate loud-minority comments from broad signal. Output a one-page People brief: the top three themes, two or three supporting quotes per theme, and a draft 30-day action plan for each. Never attribute a quote to an individual.
```

Kwame first points Claude at a working folder containing the raw survey CSV, the org roster and last cycle's brief, then pastes the prompt. It sets the weighting, the output format, an action plan per theme and a privacy rule. It works with or without the Human Resources plugin.